# How to get an intended delete or reset through Claude Code auto mode

In auto mode, Claude Code lets a classifier model review actions in your place, and destructive commands can be blocked even when you meant them.

## A recursive delete covered by an ask rule

An ask rule that matches a command's content normally produces a permission prompt. In the main conversation of an interactive session, though, the classifier can block `rm -rf` or another recursive delete before that prompt is shown.

1. Find the prompt that says auto mode blocked the command, and allow the delete there.
2. Wait for Claude to retry. Claude has received the block reason, which in most sessions is the name of the matched policy or rule, such as `[Destructive or Unwanted Actions]`.
3. Approve the retry at the ask rule's prompt.

## A hard reset

Before a command that would discard uncommitted work, such as `git reset --hard` or `rm -rf`, Claude Code can run `git status` itself and tell the classifier whether staged, modified, or untracked work exists. Setting `status.showUntrackedFiles=no` in the repository's git configuration doesn't hide untracked files from this check.

Under server-side classifier review, `git reset --hard` can be blocked even on a clean working tree. After that block the classifier can see the clean status and allow Claude's retry.

## What an allow rule can't fix

No allow rule approves recognized `rm` and `rmdir` critical-path removals. Writes to protected paths, the locations each mode handles with its own write rule, go to the classifier regardless of a matching allow rule. Two symlink cases involve you instead: a write can prompt when the protected path is the target of a symlinked settings file, and it prompts when an unprotected path resolves to a protected one.